**Q: How many API calls does a simple tool-using agent make? Say I give it a weather tool and ask what to wear in Austin today.**

That example takes two Claude API calls, one tool execution and one final answer. With `claude-sonnet-5` and a mock `get_weather` tool, the run goes like this:

1. Turn one stops with `tool_use`. Claude has no way to know the weather on its own, so it requests `get_weather` for Austin, and your code returns the temperature and conditions (`95F, sunny` in the mock).
2. Turn two stops with `end_turn`, which means Claude is done. Having read the result, it recommends wearing something light and breathable.

Your loop then prints the final text and exits.